**We're a Claude Enterprise organization automating Claude Tag from Java. Which SDK version do we need to set Slack reply behavior and a Bundle's instructions?**

Version 3.9.0 or later of the Anthropic Java SDK has everything you mention. The Claude Tag support arrived in stages. Version 3.3.0 (2026-10-23) added the Claude Tag endpoints for Claude Enterprise organizations. Version 3.8.0 (2026-11-10) added `reply_mode` to the Claude Tag Slack channel settings, and it put Claude Tag metrics into the analytics summaries and users reports.

Version 3.9.0 (2026-11-16) then added Update Bundle, the operation that sets a Claude Tag Bundle's instructions, and began returning those instructions on the Bundle. If `reply_mode` and the metrics are all you need, 3.8.0 is enough.